**How do I switch on the Compliance API in Claude Enterprise?**

*Question:* Claude Enterprise org. Where's the setting, and who flips it?

*Answer:* The setting is under Organization settings > API, and the only person in a Claude Enterprise organization who can enable the Compliance API there is the Primary Owner. The Compliance API is the interface for programmatically pulling activity feed events, chat data, and file content from Claude deployments. Parent organizations change who acts. When your organization is linked to a parent, the parent's Primary Owner enables it for every linked organization. When that parent is enrolled in Centralized Management, a parent Owner turns it on at admin.claude.com > API keys.